**Where the batches are in a batch listing**

Code that parses a listing of Message Batches from the Claude API finds the batches themselves in an array of `BetaMessageBatch` objects named `data`. Three paging values sit beside that array: the boolean `has_more`, plus `first_id` and `last_id`. Those two IDs are strings, but either may be null, so the parsing code has to allow for that. These four fields make up the response of `GET /v1/messages/batches`, the List Message Batches endpoint in the beta API reference.